A market-research agent was tested on a handful of typical questions, every Claude model looked alike, and the team picked the cheapest. In production, a few awkward requests fail, get retried and swell the bill.

The comparison looked at the wrong tasks. Claude models should be compared on the hardest tenth of the workload. On the median task all candidates look similar and the cheapest looks best, but the bill is decided by the tasks that the cheap model fails.

The tail also absorbs the money when nothing fails. On one 20-problem research run from Anthropic's published results, two problems carried 43% of the spend. For this agent, the fix is to pull the hardest tenth of real requests, run each candidate model on them through the Claude API, and compare accuracy and cost per completed task on that slice.